**When the Telegram plugin for Claude Code breaks a long answer into several messages, I believe I can choose whether they're threaded under my message. Is that so?**

Yes. The `replyToMode` key in `~/.claude/channels/telegram/access.json` controls threading on chunked replies, meaning long responses split into multiple Telegram messages. It accepts one of three values: `first`, `all` or `off`. With `first`, the default, only the opening chunk is threaded under the inbound message. Choosing `all` threads every chunk, and `off` sends each chunk as a standalone message.

```jsonc
"replyToMode": "first"
```

To change it without opening the file, run the access command in your Claude Code session:

```
/telegram:access set replyToMode all
```